**Q: We aren't a plain single-seller store. Can Anthropic's commerce-agents backend handle marketplaces, contract pricing, or having no checkout at all?**

The same backend interface covers all three shapes. On a marketplace, seller is a search dimension, and the merchant agent, the one that staff use for back-office work, acts for the operator that the session names. With account or contract pricing, the price quoted is the session account's price.

A business with no checkout of its own has a choice in Claude Commerce Agents. It can turn the cart off, or it can hand the cart to a quote, a purchase order or a hosted checkout URL.